**Q: "Local mode" for Claude Code and Cowork under HIPAA: what counts?**

In HIPAA coverage for Claude Enterprise organizations, each term points to specific places where the product runs. Claude Code (local mode) means two surfaces: Claude Code in the terminal, and Claude Code in the Code tab of Claude Desktop. Cowork (local mode) means Cowork in Claude Desktop. These are the surfaces your Business Associate Agreement (BAA) covers once the Primary Owner applies the HIPAA configuration for Claude Code and Cowork, a step separate from enabling HIPAA and currently open only to organizations with an Anthropic account team. Cloud features, such as Claude Code cloud sessions and Cowork in the cloud, aren't available after that configuration is applied.